**Q: Our dashboard groups Claude API failures by HTTP status, but the on-call team wants the error names too. Is there a fixed pairing?**

Yes. The Claude API pairs each HTTP error status with an error type string, so a lookup table covers it:

```python
ERROR_TYPES = {
    400: "invalid_request_error",
    401: "authentication_error",
    402: "billing_error",
    403: "permission_error",
    404: "not_found_error",
    413: "request_too_large",
    429: "rate_limit_error",
    500: "api_error",
    529: "overloaded_error",
}
```

Two entries are easy to mistype. The 413 type is `request_too_large`, the only name without an `_error` suffix. The overload status is 529, with type `overloaded_error`, and it is separate from 500 `api_error`, which reports an Anthropic service issue. The type string also appears in the response body, in the `type` field of the `error` object.